The low-stock Slack alert is one of the fixed templates in notify-templates, a skill of the StockPilot inventory-agent workshop. Its first line carries a warning emoji code, the SKU and the product name. The second gives on-hand quantity, reorder point and days of cover, and the third is an action line.

```
:warning: *Low stock* — {{sku}} ({{product_name}})
On hand: {{on_hand}} · Reorder point: {{reorder_point}} · Days of cover: {{days_cover}}
{{action_line}}
```

The `action_line` slot takes one of two forms, where PO means purchase order: `PO {{po_id}} placed for {{qty}} units (ETA {{eta}})` or `Awaiting review — {{reason}}`.